**The Remote Control group in Claude Desktop settings**

The **Remote Control** group, under **Settings > Code** or **Settings > Claude Code** in Claude Desktop, lets Claude Code cloud sessions connect to your computer (Pro, Max, Ultra, and Team plans). Make these changes:

* Set **Use Remote Control from your phone and other devices** to **Continue and start new sessions** or **Only start new sessions**.
* Under **Cloud sessions on this computer**, turn on **Let cloud sessions use this computer** and select **Allow**.
* Select **Add folder** if your folder isn't in **Folders**.

When Claude can't use a Windows computer, a line under **Folders** gives the reason.